Analysts using a technology briefing product complain that its answers are shallow. They want the assistant to pick a good article, read all of it, and show where its claims came from.

Combining the web search tool with the web fetch tool in one Messages API request fits this goal. Search finds candidates, while fetch retrieves full webpages and PDFs. Take a request to `claude-opus-5-6` with `web_search_20250305` and `web_fetch_20250910`, where the fetch tool has `"citations": {"enabled": true}`. The user asks, "Find recent articles about quantum computing and analyze the most relevant one in detail." In this workflow, Claude takes four steps:

1. It uses web search to find relevant articles.
2. It selects the most promising results.
3. It uses web fetch to retrieve their full content.
4. It provides a detailed analysis with citations.

The developer enables both tools and sends the question, and Claude handles the selection between searching and reading.